An `eligibility_list` object describes one version of Anthropic's zero data retention (ZDR) eligibility list. The Claude API returns it when you list versions under the `platform-efs-attestation-2026-11-05` beta. Its fields are `type`, `id`, `policy`, `created_at`, and `file`, which holds `size_bytes` and `sha256`. Compare the downloaded CSV's size and SHA-256 hash with those two values before using it, and download the whole file again if either one differs.

```json
{
  "type": "eligibility_list",
  "id": "elst_011CZkZEw1jJdr7oATSiWoB2",
  "policy": "efs_edc_20261119",
  "file": {
    "size_bytes": 8012345,
    "sha256": "9f86d081884c7d659a2feaa0c55ad015a3bf4f1b2b0b822cd15d6c15b0f00a08"
  },
  "created_at": "2026-12-01T17:00:00Z"
}
```